**Q: I assumed the keys listed on the Claude Console's API keys page include our admin ones. Also, can a script manage that list?**

That page lists a different kind of key. What the Claude Console calls an "API key" on its **API keys** page is a Developer API key, the type that works with APIs that call Claude, such as Messages. Admin API keys, which manage and report on the organization, are created on the separate Admin keys page (`platform.claude.com/keys/admin-keys`).

A script can manage those keys. A program holding a Console Admin API key can use the Admin API to manage Developer API keys, along with members, invites, and workspaces, in the organization where the admin key was created.